Claude Code artifacts, meaning the ones you publish from your own Claude Code sessions, belong to you, and you control who can open them. The sharing options available depend on your plan and organization settings. Claude Tag artifacts work differently: they are published by sessions in Slack, and anyone with access to the source Slack channel can open them.